Auto mode in Claude Code applies each change without a per-edit prompt, once the engineer has iterated on the plan and approved it. Claude Academy's AI-native SDLC playbook describes the resulting shift: the engineer moves away from watching the agent make edits and toward reviewing artifacts after longer autonomous sessions. When used with worktrees, auto mode also enables parallelism across individuals and the team.